Claude Fable 5 did not fundamentally change security at Balyasny Asset Management, the firm's Chief AI Officer Charlie Flanagan said in September 2026. In his words, "A more capable model does not receive broader authority simply because it can reason or plan more effectively." At the firm, models can use only the tools and data sources approved for that user and task, and they cannot grant themselves more access. Investment judgment and accountability remain with people.